Active (latest) is the status that Anthropic assigns to Claude Haiku 5.5, the model with the Claude API ID `claude-haiku-5-5`. Its release took place on October 7, 2026. Retirement will come no sooner than October 7, 2027. That second date is the earliest the model could be retired, and it should not be read as an announced shutdown day.